**`:` emoji shortcodes in the Claude Code prompt**

`:` begins an emoji shortcode in the Claude Code prompt. A shortcode is an emoji's name between two colons, in the form `:name:`, and typing it in full inserts the emoji. A partial entry works differently: after the `:` and two or more characters, Claude Code shows emoji suggestions.